`time_bucket_width` decides what a row stands for when Usage and Cost Analytics API cost results are grouped by actor. Leave it out and each Claude Enterprise member is one row, with the highest spender first by default. Set it to `"1d"` and each member has a row for every day with usage, dated by that row's `starting_at`. The daily form in the Python SDK looks like this:

```python
cost_rows = client.beta.organization.analytics.cost.list(
    starting_at="2026-06-09T00:00:00Z",
    ending_at="2026-06-23T00:00:00Z",
    time_bucket_width="1d",
    actor_types=["user_actor"],
    group_by=["actor"],
    limit=1000,
)
```